After two hours of debugging a memory leak, Sanjay notices that the helper investigating the cache layer understands the problem better than the Claude Code session that is coordinating everyone. He would like to put that helper in charge and close the original session.

Claude Code agent teams don't allow the swap. In this experimental feature, enabled with `CLAUDE_CODE_EXPERIMENTAL_AGENT_TEAMS=1`, the coordinating session is the lead and the helpers are teammates, each an independent Claude Code instance. The lead is fixed: the main session holds the role for its lifetime. A teammate can't be promoted to lead, and leadership can't be transferred.

Sanjay can still make use of the well-informed teammate. He can talk to it directly without going through the lead, and teammates communicate directly with each other, so it can share its findings with the rest. Managing the team remains the lead's job.